**Decision guide: which component of the Proposal & eSign Proposals plugin fits the task?**

Proposal & eSign Proposals is a Claude marketplace plugin from Automations.app. The questions below sort four of its components by the job at hand, following the plugin's listing.

**Are you proposing digital or creative work?** A studio quoting a web build, a UX project or a CRM project falls within `creative-and-digital-proposals`. That component writes client proposals for design, UX, web builds, IT, cybersecurity, CRM, software and other digital services.

**Is the job an event, a construction project or a field service?** A caterer, a photographer or a facilities company is covered by `events-and-field-services-proposals`. The listing says it writes event, photography, catering, construction, field services, facilities and logistics proposals.

**Do you need the commercial part of a proposal?** When the missing piece is a quote table, a set of commercial options, a milestone invoice or a statement of assumptions, the match is `pricing-and-proposal-options`, which builds those four things for proposals.

**Have the proposal terms been confirmed?** If so, `contracts-and-client-documents` is the relevant component. It takes confirmed proposal terms and turns them into drafts for contracts, client documents, renewals, handoffs or changes.

The first two questions concern the type of service being sold, and the last two concern the type of document needed. A single job can therefore match more than one component. A construction firm, for instance, could find its proposal under `events-and-field-services-proposals`, its milestone invoices under `pricing-and-proposal-options`, and its contract draft under `contracts-and-client-documents`.